A developer wiring up a podcast-production tool created his tunnel deployment folders under his own login. He has now noticed that the containers don't run as that user, and he wonders how they are supposed to write credentials to disk.

In the Docker Compose deployment of MCP tunnels for Claude Platform (research preview), the containers run as the non-root UID `65532` and need write access to the `data/` directory. The remedy is to give that UID ownership when preparing the deployment directory for the programmatic-access flow:

```bash
mkdir -p mcp-tunnel/{config,data}
cd mcp-tunnel
sudo chown 65532:65532 data
```

These commands create `config/` and `data/` inside `mcp-tunnel/`, move into that folder, and change the owner of `data/` only. The setup component, run with `--output=dir:/data`, can then store its output there.